**Q: I just need my app to hear about Zoom events, nothing fancy. Webhooks are the simpler default, right?**

Right. The partner-built Zoom plugin for Claude (anthropics/knowledge-work-plugins) compares webhooks with WebSockets in its `zoom-general` reference skill and rates webhooks best for most use cases, with the simpler setup of the two. Zoom webhooks deliver event notifications as an HTTP POST to your endpoint. The comparison lists two costs. Latency is higher than with the persistent connection covered by `zoom-websockets`, and you need a public endpoint to receive the requests.